**Q: Which main models can call the Claude Code advisor? Is Haiku left out?**

Haiku is included. The advisor, a deprecated tool through which your session's main model consults a second model, works with these main models:

- Fable
- Opus 4.6 or later
- Sonnet 4.6 or later
- Haiku 4.5
- Haiku 5.5

A few conditions apply. Haiku 4.5 can call an advisor but can't act as one. Haiku 5.5, as main model or as advisor, requires Claude Code v2.1.293 or later. Fable models require Fable access, with Fable 5.1 needing v2.1.257 or later and Fable 5.2 needing v2.1.321 or later. The advisor you choose must also rank at or above the main model in Claude Code's capability ranking.